**Q: We haven't sorted out authentication yet. What happens if I skip the identity question when scaffolding a commerce agent?**

`/scaffold-commerce-agent`, from the commerce-builder plugin in `anthropics/commerce-agents`, applies a three-part default. First, it binds a fixed development principal (a stand-in for the user or merchant identity) at session start, with a TODO naming where the real one will come from. Second, the memory-personalization flow stays unindexed, meaning it is left out of the agent's v1 index of flows, until a real principal exists. Third, times follow the server's clock instead of the user's time zone. Like any skipped question, this default is listed as an assumption when the plan is played back to you.